**Initial "running" ack plus an instant progress note**

*My handler acknowledges an async tool call with `status: "running"`, then immediately adds a second running result with the job ID. The Claude Messages API says `each tool_use must have a single result`. Do I merge them?*

For a call's first running result, the fix is to remove the newer running result and send its output after Claude's next response. The 400 appears because the two results have no response from Claude between them.

Had the newer result been final, for example because the job finished instantly, you'd replace the pair with that final result alone. Merging two results into one block is the fix for a different case, where the older result is a later progress update.